A product lead for a Claude-powered homework-feedback app reads that two prompt versions "tied" on the eval and writes in the release note that they behave identically.

That claim goes further than the result. A tie in a prompt ablation (a comparison of a prompt with and without one block) is relative to the metric used. In one measured two-cell ablation, a cleaned opener and the same opener plus a forced-reasoning ritual tied exactly on the held quality gate and landed within 2% on cost. The partial-credit diagnostic, a separate score, still moved between them.

An accurate note for the cost-reduction work names the metric on which the versions tied and mentions any diagnostic that shifted. It describes the block as dead weight only at the scale the test could detect.